How does the Claude API confirm that reasoning passed back by an application is authentic? The question arises when thinking is combined with tool use, because the developer returns Claude's earlier thinking block along with the tool results. The API checks authenticity with a cryptographic signature, so the signature is part of what the developer includes when sending that unmodified thinking block.